An operations analyst builds a dashboard with one row per agent run for a team that uses Claude Managed Agents. He adds an alert for any span that can't be assigned to a run, and it fires every time the admin page lists the runs.

The attribute he should key on is `anthropic.session.id`, a string on OpenTelemetry spans that holds the Managed Agents session ID. It exists only where a span concerns one session. Methods that don't act on a single session have no such ID to record, so their spans leave the attribute out. The listing call is one of them: its span, `anthropic.sessions.list`, has no `anthropic.session.id`. The absence there is expected behavior, so his alert should skip spans for methods like that one and check only those that operate on a particular session.